# The earnings-preview skill: purpose and shape

Anthropic's anthropics/financial-services repository on GitHub collects reference agents, skills and data connectors for financial-services workflows. One of its agent plugins, earnings-reviewer, contains a skill named `earnings-preview`, defined in a SKILL.md file of instructions for Claude. The skill builds pre-earnings analysis with estimate models, scenario frameworks and key metrics to watch. It is meant for the period before a company reports quarterly earnings, when an analyst wants to prepare positioning notes, set up bull and bear scenarios, and identify what will move the stock.

The skill's description lists the phrases that trigger it: "earnings preview", "what to watch for [company] earnings", "pre-earnings", "earnings setup" and "preview Q[X] for [company]". The bracketed parts stand for the company name and the quarter number.

Its workflow has five steps in a fixed order:

1. Gather context.
2. Build a key metrics framework.
3. Run scenario analysis.
4. Create a catalyst checklist.
5. Produce the output.

The fifth step yields a one-page earnings preview. That page states the company, the quarter and the earnings date. It then carries a table of consensus estimates, the key metrics to watch ranked by importance, a bull/base/bear scenario table and the catalyst checklist. A trading setup completes it, covering recent stock performance and the implied move from options.

The repository's README states that nothing in the repository constitutes investment, legal, tax or accounting advice. Its agents draft analyst work product for review by a qualified professional, they do not make investment recommendations, and every output is staged for human sign-off.